"I already stored a GitHub login for the agent, so why does the setup code ask for a token again?" The question comes from a new hire on a wedding-seating planner written in Java.

The GitHub session setup for Claude Managed Agents in the Anthropic Java SDK (beta namespace) has two distinct credentials, set in two places. One is the GitHub MCP credential. It is held in a vault, a store for credentials, and the vault is attached to the session with `.addVaultId(vault.id())`. The other is the GitHub token of the mounted repository, given with `.authorizationToken(...)` on the repository resource itself.

```java
var session = client.beta().sessions().create(SessionCreateParams.builder()
    .agent(agent.id())
    .environmentId(environment.id())
    .asyncTools(BetaManagedAgentsSessionAsyncToolsEnabledParams.builder().build())
    .addVaultId(vault.id()) // vault holds the GitHub MCP credential
    .addResource(BetaManagedAgentsGitHubRepositoryResourceParams.builder()
        .url("https://github.com/org/repo")
        .mountPath("/workspace/repo")
        .authorizationToken("ghp_your_github_token") // repository token
        .build())
    .build());
```